"Insufficient scope: Activity Feed" is the Claude Compliance API case in which `GET /v1/compliance/activities` returns 403 with type `permission_error` because the key lacks `read:compliance_activities`. It has two fixes. One is to create a new Compliance Access Key (`sk-ant-api01-...`) that includes the scope, as an existing key's scopes are immutable. The other is to use a Claude Console Admin API key (`sk-ant-admin01-...`). That second route fails if the Admin API key was created while the Compliance API was not enabled for the organization.